**Where the geo values and key-value pairs appear after archiving a Workspace (Claude API)**

The values `"unrestricted"`, `"global"` and `"us"` are set on `allowed_inference_geos`, `default_inference_geo` and `workspace_geo` respectively, and those three keys are grouped in an object called `data_residency`. Key-value pairs such as `"env": "prod"` and `"team": "platform"` live in a separate object called `tags`. Both objects, with these values, are part of the example response from `POST /v1/organizations/workspaces/{workspace_id}/archive`, the Claude API's Archive Workspace endpoint.